A join in a sporting-goods wholesaler's data warehouse matches feed events to plugins by ID. It works for uploads and deletions, yet rows about who may use a plugin never find a partner.

Those rows are `plugin_installation_preference_updated` events from the Compliance API Activity Feed. Claude Enterprise emits one when an installation setting is set or removed. An installation setting controls who can use an organization-owned plugin, for the whole organization or for one group.

This event does not identify the plugin by its `id`. It uses the plugin's `name` together with its `marketplace_id`. The warehouse query therefore needs a second lookup keyed on that pair, while the plugin inventory itself comes from the Plugins API's `GET /v1/organizations/plugins`. With that lookup in place, access changes line up with the right plugin.